**Where machine hours in a quote come from**

To decide how many machine hours each operation carries, a quote can draw on the current routing first, then actuals from closed jobs, then the confirmed design, and finally first principles. The `quote-build` skill of the Claude for Manufacturing plugin labels these as the rungs of a ladder and has Claude use it only after capability has been flagged. Three rules apply: a `probable_standard` value cannot rank above the confirmed design (rung 3), a routing that has been superseded is displayed without being priced, and setup is kept apart from run time on all four rungs.